Estimating the work to connect Claude to a brewery's batch-tracking server, a developer adds three tickets: block outside callers, verify the proxy's identity, and keep requests from landing at some other company.

With an MCP tunnel in Claude Enterprise, the shared responsibility model assigns these tasks to Anthropic:

* Restricting tunnel access so that only Anthropic can send requests
* Validating the brewery's server certificate against its certificate authority (CA) before any request goes to the proxy
* Sending Claude's requests only to tunnels that the brewery's organization owns

Authentication stays on the developer's list. A system between Anthropic and the proxy can still inject its own requests despite the access restriction, and the proxy doesn't authenticate its caller. The brewery therefore requires OAuth on each MCP server and restricts network access to the proxy and the servers.